Scheduled tasks in Claude Code Desktop, the Code tab of the Claude desktop app, run Claude automatically on a recurring basis. Examples include a daily code review every morning, a weekly dependency audit, and a briefing that pulls from your connected tools. The Code tab is available with a Pro, Max, Ultra, Team, or Enterprise subscription.